The `student_materials` document for social studies in Anthropic's `k12-lesson-plan-creation` skill (repository anthropics/k12-teacher-skills) has four sections: a student-task callout with the supporting question, the two sources, the analysis questions each grouped with an answer box and followed by a page break, and the exit ticket with an answer box of about 180pt.

```
sections:
  "Supporting question"    callout(student-task) from_shared:supporting_question
  "Sources"                from_shared:source_a ; from_shared:source_b
  "Analyze the sources"    for each question k:
                             group[ {type: from_shared, key: qk, label: "k"},
                                    answer_box ]
                           page_break
  "Make your claim"        group[ from_shared:exit_ticket, answer_box ~180pt ]
```